**Q: I'd like people to land in the call with audio hooked up but muted, and camera on. Where does that get set in the Zoom Video SDK for Windows?**

It's set on the join structure, `ZoomVideoSDKSessionContext`, through two nested option fields. `videoOption` is a `ZoomVideoSDKVideoOption`, whose boolean `localVideoOn` starts the user with video on. `audioOption` is a `ZoomVideoSDKAudioOption` with two booleans: `connect` connects to audio and `mute` starts muted. These definitions appear in the Windows API reference of the partner-built Zoom plugin in Anthropic's knowledge-work-plugins repository. For the state you describe, alongside the required `sessionName`, `userName` and `token`:

```cpp
ZoomVideoSDKSessionContext context;
context.videoOption.localVideoOn = true;
context.audioOption.connect = true;
context.audioOption.mute = true;
```